**Did the cost code field become a fixed list?**

A finance analyst at an engineering firm notices that staff can no longer type free-form cost codes on their Claude projects, and she wants to know when that rule changed. A tag key is a label for Claude projects, such as a cost code. The Compliance API activity feed, `GET /v1/compliance/activities`, logs changes to it as `claude_project_tag_key_updated`.

```
GET /v1/compliance/activities?activity_types[]=claude_project_tag_key_updated
```

She looks for records whose `action` is "allowed_values_changed". Only those records contain `allowed_values_type`, which reports what the key accepts after the change. The value "list" means that only values from the key's list are accepted, while "any" means a value need not be on that list. A third possible value is "unspecified". Records with any other `action` do not include the field.